Step 3 of the `/legal-clinic:draft` skill in Anthropic's claude-for-legal repository is called "Apply jurisdiction," and it covers more than caption format. It addresses service requirements, meaning who gets served, how and by when under the court's rules. It also addresses local quirks: page limits, font requirements and standing orders. The instruction to Claude is to apply whatever rules the clinic has ingested and to flag whatever it has not.